On Kubernetes, the namespace of your pod and its Kubernetes service account are the values to enter when deriving a SPIFFE ID for Claude API federation with a token file. They describe the location of the process that Idira Secure Workload Access (SWA) identifies, and in this setup that process is spiffe-helper, which fetches the JWT-SVID token. To verify the result, inspect the claims after configuring the environment variables on the workload.